**Newbie question. The project I joined lets Claude Haiku 3.5 run Python through some built-in tool with a date in its name. Do I touch that when we go to Claude Haiku 5.5?**

Check which version it is. That feature is the code execution tool, and the dated suffix marks its version. Claude Haiku 5.5 accepts `code_execution_20250825` and later versions.

Search your requests for `code_execution_20250522`. That is the older, Python-only version, and if you find it, move to `code_execution_20250825` or a later version as part of the migration. A project that already declares `code_execution_20250825` or something newer is on a version Claude Haiku 5.5 accepts. The same upgrade applies to code coming from Claude Haiku 3.